An accessibility-audit agent crawls a retailer's website, fetching the markup of each page, noting the problems and moving on. Hundreds of fetched pages pile up in the conversation, though the agent needs each one only until it has been reviewed.

Tool result clearing, a context editing strategy in beta on the Claude API, targets this pattern. The strategy `clear_tool_uses_20250919` clears tool results once the conversation context grows beyond a configured threshold. It works best for agentic workflows with heavy tool use, where older results such as file contents or search results are no longer needed after Claude has processed them.

These Python SDK arguments to `client.beta.messages.create` enable it with default settings:

```python
betas=["context-management-2025-06-27"],
context_management={"edits": [{"type": "clear_tool_uses_20250919"}]},
```

Clearing invalidates cached prompt prefixes, so a team using prompt caching can set `clear_at_least` to ensure that a minimum number of tokens is cleared each time.